Access to self-hosted Claude Managed Agents is granted on request and is not open by default. In this form of Managed Agents, you operate the server, its database, and the sandboxes yourself. The request goes to your Anthropic account team. A second path exists for people whose Claude Console organization has already been given access: they sign in to the Claude Console at https://platform.claude.com and switch to that organization.